# Worked Example: Three Outcomes of a Task-Augmented Tool Call

A requestor wraps `tools/call` in a task with ID `786512e2-9e0d-44bd-8f29-789f320fe840`, following SEP-1686 (Tasks). That Model Context Protocol proposal, created 2025-10-20, preserves the experimental tasks design of the `2025-11-25` specification as a historical record. The receiver is the server that executes the call. Errors reach the requestor either as JSON-RPC protocol errors or as task execution errors shown in the task's status.

**Outcome A: the result is requested too soon.** The task is still `working` when the requestor calls `tasks/result`. The receiver MUST return a protocol error whenever the status is anything but `completed`:

```json
{
  "jsonrpc": "2.0",
  "id": 72,
  "error": {
    "code": -32602,
    "message": "Cannot retrieve result: Task status is 'working', not 'completed'"
  }
}
```

Code `-32602` means Invalid params. The requestor goes back to polling with `tasks/get`.

**Outcome B: execution fails.** The underlying request breaks down while running, so the task becomes `failed`. The `tasks/get` reply is a normal `result` containing `"status": "failed"`, and it SHOULD add an `error` string such as `"Tool execution failed: API rate limit exceeded"`. No JSON-RPC error object is involved. Since `failed` is not `completed`, calling `tasks/result` here would draw `-32602`, so the `error` field is the place to read the details.

**Outcome C: the tool reports its own error.** The tool returns a result with `isError: true`. Because `tools/call` has error semantics of its own, the task should still reach `completed`. The requestor calls `tasks/result`, receives the `CallToolResult` structure, and finds the error information there.